Zero data retention eligibility and HIPAA readiness eligibility both extend to `/v1/messages` requests that give Claude file viewing and editing through the `text_editor` tool. The zero data retention status carries one condition: restrictions apply to Covered Models. The file operations are carried out in the developer's environment, because the text editor tool is a client-side tool.